The input of a personal benchmark item is the material that Claude works on, for example a paragraph from a draft. According to the Claude Academy course "AI Fluency for Scientists" (beta), this input has to be exactly the same every time you run the benchmark. If it changes between runs, you can't compare the results of those runs.